Viewers of a shared Claude conversation can read the messages in it, but they cannot inspect the raw results that came back from integrations during the chat. Claude hides that retrieved data from the snapshot so the underlying data stays private. This applies to chats that use MCP integrations, where MCP stands for Model Context Protocol and the hidden data is what MCP tool calls returned.